Update Bundle Repositories, a beta Claude API endpoint for Claude Tag, works on two lists of GitHub repositories: those a Bundle grants Claude write access to and those it grants read-only access to. The endpoint treats an omitted list differently from a blank one. A list left out of the request is unchanged. A list sent as null, or sent as an empty list, is cleared. For example, a request that omits the write-access list and sends null for the read-only list clears only the read-only list.